**We keep a local copy of an eligibility list. My understanding is that I can check for a newer version by asking for just one result and comparing IDs. Does that work?**

Yes, that is the documented approach in the Claude API's beta User Profiles API. Call List Eligibility Lists, `GET /v1/user_profiles/eligibility_lists`, with `limit=1`, using `policy` to name the list you care about. Versions come back newest first, so the single result is the newest version. Compare its `id` with the `id` of the version you hold: a different `id` means the newest version has changed from yours. Only platforms that Anthropic has approved for this can make the call.